The prerequisites for synthesis in `/claude-api build-eval` are small but fixed. Before generating eval cases for a Claude app from its codebase, the workflow collects three to five real examples from the developer, plus a sentence on what makes a case hard in that domain. The generated cases are then variations of those examples. Inventing cases from the system prompt alone is what the workflow avoids.